**Q: So I hit join in my Unity app using the Zoom Video SDK and it fails right away, no delay at all. Any idea what usually causes that?**

Check the token and the session fields. The fast decision tree in the Video SDK Unity 5-Minute Preflight Runbook, part of the partner-built Zoom plugin in Anthropic's knowledge-work-plugins repository, maps a join that fails immediately to two causes: an invalid or expired token, or a session field mismatch. The token is the session JWT that your backend generates. The session fields that the runbook says must be resolved before joining are `sessionName`, `userName` and the role type, so those are the values to check for a mismatch.